**Sandbox copying: conditions per runtime**

Sandbox copying is the part of the preview Files API in self-hosted Claude Managed Agents that places attached files in a sandbox and carries an agent's outputs back. Its availability follows the way the sandboxes run:

- **Docker Compose:** it begins as soon as the Files API is turned on.
- **Kubernetes:** it has to be turned on as a further step, on top of the Files API.
- **Workers that you start yourself:** these need a different method for moving data in and out.